**Estimating how many tokens a picture uses**

An image in a message is not free of token usage, and the amount depends on its dimensions. To estimate it, divide the width by 28 and round up, do the same with the height, then multiply the two results. A 1000 by 1000 pixel picture gives 36 on each side, for 1,296 tokens in total. Written out, this is tokens = ⌈width / 28⌉ × ⌈height / 28⌉, the per-image token formula that the Claude Academy course "Claude with Amazon Bedrock" gives for Claude's vision capabilities.